Mei has been told to plan costs for the new staff her veterinary clinic will take on next year. She dislikes setting up columns and sums from nothing, and she wants the practice manager to be able to work on the file too.

Claude Sheets, which Anthropic launched in beta on November 10, 2026, is a spreadsheet that Claude builds and edits with the user. Claude can generate tabs, formulas, formatting, and drop-downs, often from just a prompt. Anthropic's own examples are asking for a campaign tracker or a hiring budget, so Mei can start by asking for a hiring budget.

When she requests changes, Claude can edit in the cells, and it outlines each new edit so she can track what changed. Sheets can be shared with a team, which lets Mei, the practice manager, and Claude work on the same budget.